**Limiting an audit feed to a single Claude for Government organization**

When a log collector should see the audit events of one organization and no others, the place where its key is created decides the matter. A key made in that organization's admin portal covers that organization alone, whoever ends up using it. The steps are to open **Settings > Admin API keys** in the organization admin portal and select **Compliance activity feed** while creating the key, which then works with the Claude for Government Compliance API.